# Watch sheet for a forward proxy cutover with a running MCP tunnel

Use this sheet while outbound traffic from a Claude Enterprise MCP tunnel stack is switched to a forward proxy. Keep the tunnel client's log open. It refers to Anthropic's tunnel endpoints as `relay`.

**Leave alone**

- `relay disconnected, reconnecting`: The client restores the connection itself, and new requests use another open one. The line isn't proof that the cutover broke anything, because Anthropic can close connections at any time, its own deployments included.
- `HTTP 503 Service Unavailable` or `authentication service unavailable`: Wait for the client's retry. Don't issue a token, as it won't help.

**Act**

- `HTTP 403 Forbidden`: Go through every restriction in use. Confirm that the forward proxy allows WebSocket upgrades and that any Tenant Restrictions list includes the tunnel's organization. If an egress address is missing from the IP allowlist, ask an Owner to add it. A new token doesn't resolve this status.
- `certificate signed by unknown authority`: Work through the forward proxy instructions from **Choose what the forward proxy inspects**. At **Continue the deployment**, take the case for a running stack.

**Switch to diagnosis** when any of these holds:

- The `attempt` value keeps rising.
- All connections stay down for more than 1 minute.
- A pod stops being Ready.

The client then counts as never connecting, so run its `doctor` command and fix the failing check. On Helm, replace `<pod>` with a pod that isn't Ready:

```bash
kubectl -n mcp-tunnel exec <pod> -c tunnel-client -- \
  /tunnel-client doctor --config /etc/tunnel-client/config/tunnel-client-config.yaml
```